`$.ui.ask` in a Claude Code mod is answered during a test by a `tool.call` stub, a hook registered with `on` in Claude Code's place. The reason is that the question is delivered as a call to the `AskUserQuestion` tool. The stub's `result.answers` maps the question text to the chosen answer. When the mod also passes on other tool calls, have the stub inspect `e.tool` first.

```typescript
on('tool.call', ($, e) => ({ result: { answers: { [e.questions[0].question]: 'Run it' } } }))
```